**Per-message effort (Claude API, beta)**

Per-message effort is a beta feature of the Claude API's Messages API, available on select models. It sets a new effort level for the later turns of a conversation by means of a `system` message placed in `messages`. The effort value at the top level of the request stays as it was. Because that value and the earlier messages don't change, the cached prompt prefix still matches, and the conversation keeps its prompt cache after the switch.